Editing your live server's OAuth app while Anthropic still has your connectors under consideration can wipe out the pending request. The trigger is specific: the change has to start a review of the app. When it does, the open connector review request is canceled, and you ask again after the app review ends. This rule is part of sign-up from your connector, the Signing in with Claude beta feature through which Claude presents **Continue with Claude** when a person adds your connector.